Access Transparency is the Claude Platform feature that records views of an organization's data by people at Anthropic. Each time someone at Anthropic views the data, the organization gets an `anthropic_access` event, provided that Access Transparency covers that access. Coverage has limits, since the feature does not extend to every piece of data in the organization.